"Setup component authentication failures" is the troubleshooting topic for a `helm install` of Anthropic's MCP tunnel chart (Claude Platform, research preview) that ends in a hook error. It applies to installs with programmatic access, where the setup component authenticates through Workload Identity Federation to fetch the tunnel token and register a CA. That component runs as Helm's pre-install hook Job, so a hook error during installation points to it.